Oskar opens a campaign mockup on the old design site and finds he can't change anything in it.

A read-only project in standalone Claude Design has most likely moved to Claude, and a banner at the top says so. Its owner may have moved it, or it went along with other projects. Oskar clicks "Open in Claude" in the banner to keep working. If Claude says "This artifact is private," he clicks "Request access," or asks an admin in his organization when that button is missing. If the banner names someone to ask, he asks that person to share the artifact.

No banner points to a different cause: he may have only view access, or his individual plan may have ended. With an ended plan, he can still move his own projects to Claude, download them, or delete them.